**Q: Which model IDs accept `output_config.effort` on a system message inside `messages`?**

That capability is per-message effort, a Claude API beta enabled with the `mid-conversation-output-config-2026-07-01` header. Ten models support it:

- Fable: `claude-fable-5-2`, `claude-fable-5-1`
- Mythos: `claude-mythos-5-2`, `claude-mythos-5-1`
- Opus: `claude-opus-5-6`, `claude-opus-5-5`, `claude-opus-5`
- Sonnet: `claude-sonnet-5-6`, `claude-sonnet-5-5`
- Haiku: `claude-haiku-5-5`

Models outside this list, such as Claude Fable 5, don't support the feature and return a 400 error when they receive a per-message effort change. Cloud platforms don't all carry the full list. On Amazon Bedrock, for example, Claude Opus 5 rejects a per-message effort change.